# How to keep a global npm 12 install of Claude Code working

npm 12 skips install scripts by default, and Claude Code needs its postinstall script to place the native binary. These steps allow the script through `allow-scripts`, a setting in your user npm config. They are meant for a global npm install. Use the native installer instead for a local install in `~/.claude/local`, or if your `package.json` scripts call `npm install` under pnpm 9, pnpm 10, Yarn 1 or another tool that passes them the setting.

**1. Move off 12.0.x.** If `npm --version` shows 12.0.x, update to 12.1 or later before saving anything. On 12.0.x, the saved setting can make project installs started by an `npx` tool or an `npm run` script fail with `EALLOWSCRIPTS`.

```bash
npm install -g npm@latest
```

**2. Read the current list.** The command in step 3 overwrites the whole value, so note what is there.

```bash
npm config get allow-scripts
```

**3. Save the setting.** Put any packages from step 2 inside the quotes, as in `"allow-scripts=@anthropic-ai/claude-code,<package>"`.

```bash
npm config set "allow-scripts=@anthropic-ai/claude-code" --location=user
```

**4. Reinstall**, then check that `claude --version` prints a version number.

```bash
npm install -g @anthropic-ai/claude-code@latest
```

An `EACCES` failure in step 1 or step 4 means you should switch to the native installer and not retry with `sudo`.

From now on npm runs Claude Code's install scripts at every install and update. It also runs them in project installs whose `package.json` sets no `allowScripts`.

**Reversing the change.** Set the list again without `@anthropic-ai/claude-code`, or drop the entire list:

```bash
npm config delete allow-scripts --location=user
```

On npm 12, `Error: claude native binary not installed.` then comes back after your next update.